At harvest time, a vineyard's crew app sends Claude Sonnet 5.5 the day's picking log and asks for bin totals per picker. It runs at `low` effort with structured outputs, the Claude API feature that makes the response text JSON matching a schema. The JSON is always well formed, but some totals are off.

On JSON tasks that take a few steps of working out, such as totaling a document's figures, applying a rule or ranking items, Claude Sonnet 5.5 often answers without thinking first. This happens particularly at `low` and `medium` effort, the setting that controls how much the model thinks. Structured outputs leave only JSON in the response text, so thinking is the one place to do the arithmetic, and skipping it can lower accuracy.

With adaptive thinking, two changes help: ending the system prompt with `Think the problem through before you answer.`, or using `xhigh` effort.